**I assumed every `role: "system"` message inside `messages` was a beta feature. Which betas do I really need on Claude Fable 5.2?**

That assumption is too broad. On Claude Fable 5.2, the Claude API accepts a plain mid-conversation system message, one that holds ordinary text, without any beta. Two extras do need one:

- `clear_at`, which scopes a system message to a single turn, uses `mid-conversation-system-clear-at-2026-08-21`.
- The tool-change blocks `tool_addition` and `tool_removal`, which announce or withdraw a tool, use `mid-conversation-tool-changes-2026-07-01`.

Placement rules apply with or without a beta. A system message must follow a user message, or an assistant message that ends in a server-tool result, and anywhere else it returns a 400. A tool change must follow a user message.